**Add destination** is a button you click twice when you create an OpenTelemetry destination in the Claude Console. The first click, on your organization's OpenTelemetry settings page at https://platform.claude.com/settings/opentelemetry, starts the new destination. You then fill in its fields, where **Name** is optional and could be "Acme's observability platform." The second click on **Add destination** saves it. Adding a destination requires the admin role.